A developer at a travel startup wrote a script that walks the message list of her itinerary agent and deletes old flight searches and leftover reasoning by hand. It breaks whenever the agent's flow changes, and she wants the API to do the pruning.

Context editing on the Claude API is built for this. It lets an application prune stale content, such as an old bulky tool result, that would otherwise linger in the agent loop. There are two clearing edits. `clear_tool_uses` removes older tool results and leaves a short placeholder, and `clear_thinking` removes thinking blocks from prior turns. The feature is in beta: in the Python SDK she passes `betas=["context-management-2025-06-27"]` and a `context_management` argument containing an `edits` list to `client.beta.messages.create`. For tool clearing, each clear invalidates the prompt cache from the edited point forward, so clears should stay infrequent.